Before deciding on anyone's appeal for more spending room in Claude Enterprise, an admin wants to see who asked and the context around each case. The Spend Limits API provides both, and viewing them takes only the `read:spend_limits` scope on an Enterprise Admin API key. These appeals are called spend limit increase requests. The first call below returns the list, and the second opens one request by its ID:

```text
GET /v1/organizations/spend_limit_increase_requests
GET /v1/organizations/spend_limit_increase_requests/{id}
```